"Measured" is a diff tag in a measured latency search on a Claude API workload, and it has a precondition: the change must have met the eval. It is open to three statuses from the options table, the search's one-row-per-lever record, namely kept, dropped and can't tell. Until a change with one of those statuses has met the eval, its diff is tagged "quality not checked" instead.